**"Cannot determine the safety" in Claude Code's auto mode**

A Claude Code message that names a model and says auto mode "cannot determine the safety" of an action means that a classifier request failed. The classifier is the model that reviews actions in auto mode before they run. This message is separate from the report that auto mode is unavailable. The failure is usually transient. On Amazon Bedrock, however, it can repeat until your account can invoke the model named in the message.